**My requests didn't shrink after compacting**

*I ran on-demand compaction on the Claude API and got a summary block, yet my next request is as long as before. Wasn't Claude supposed to forget the old turns?*

Trimming the history is your application's job. With on-demand compaction (beta, header `compact-2026-09-04`), the returned `compaction` block stands in for the messages that it summarizes, and you make the swap. Delete the summarized messages, put the block at the very start of `messages`, and add the new turn behind it:

```json
[
  {
    "role": "assistant",
    "content": [
      { "type": "compaction", "content": "Summary of the conversation: ...", "signature": "EuYBCkQY..." }
    ]
  },
  { "role": "user", "content": "Now name the fields for Step." }
]
```

Claude then receives the summary in the spot that the old messages occupied. Copy the real block unchanged, signature included, and send the beta header on this request too.